To find an error, read its stack trace, and see which users it affected, an AI assistant can work through a single plugin from the Claude marketplace. The same plugin handles queries over logs and events, which are written with BadgerQL, and it lets the assistant manage check-ins, alarms, and dashboards. These abilities come from the listing for Honeybadger, which describes the plugin as Honeybadger's official MCP server.